`claude plugin validate` is the Claude Code shell command that checks a plugin manifest, a marketplace manifest, or the skills, agents, and commands in a directory. Its `<path>` argument can be a manifest file or a directory. The command ends with an exit code that a CI job can act on: `0` when validation passes, `1` when it fails, and `2` for an unexpected error in the validator itself.

```bash
claude plugin validate <path> [options]
```